A freelance developer has connected a tutoring agency's scheduling site to Zoom, and this morning the calls come back rejected with terse messages about the credential she sends. She wants one place that covers these errors.

The partner-built Zoom plugin in Anthropic's knowledge-work-plugins repository on GitHub has a troubleshooting file for this in its rest-api skill, titled "Token + Scope Playbook (Invalid Access Token / Missing Scopes)". It sits at `partner-built/zoom-plugin/skills/rest-api/troubleshooting/token-scope-playbook.md` and covers the most common Zoom REST API forum failures:

- `401` / `403` responses
- `"Invalid access token"`
- `"does not contain scopes"`
- `"Access token is expired"`

If her error is one of these, the playbook applies. The Zoom plugin itself is a Claude plugin for planning, building and debugging Zoom integrations.